**Briefing for administrators: Claude Code 2.1.326**

This briefing covers changes in version 2.1.326 of Claude Code, Anthropic's agentic coding tool, that affect people who manage it for a team.

**Telemetry.** The release added `OTEL_RESOURCE_INCLUDE_HOST`, which includes `host.name` and `host.id` in OpenTelemetry resource attributes. It is off by default.

**Features that are switched off.** A provider, or an environment variable such as `DISABLE_TELEMETRY`, can turn features off. `/status` gained a row that says when this has happened. A command that is off because of the provider, the sign-in or such a variable now states the reason, where it used to answer "Unknown command".

**Managed MCP configuration.** When an administrator adds `managed-mcp.json` during a session, MCP servers stop loading. Claude Code now shows a message that explains why.

**Plugin files.** When a malformed `plugin.json` field such as `author` or `homepage` is ignored, a note now appears in `/plugin` and in `claude plugin list`.

**Signing out.** In the terminal, `/logout` and `claude auth logout` now retry revoking the login. If the server doesn't confirm the revocation, they say where to revoke it.

**Sessions followed from a phone or browser.** Secret masking was improved in push notifications from Remote Control sessions and cloud sessions. Remote Control replies from `claude remote-control`, Claude Desktop and VS Code sessions now stream to the phone or browser as they are written.